# Questions and answers: client tools in Message Batches

These answers concern the beta Create a Message Batch endpoint on Claude Platform, `POST /v1/messages/batches`, where each request can list tools in `params.tools`.

**What are tools good for in a batch request?**
They suit workflows in which client-side tools and functions are run. They also serve the broader case in which the goal is simply to have the model produce a particular JSON structure.

**Who runs a client tool?**
The developer does. Suppose a request to `claude-opus-5-5` defines `get_stock_price` and asks "What's the S&P 500 at today?". The response might include a `tool_use` content block, which names the tool and supplies its input:

```json
{"type": "tool_use", "id": "toolu_01D7FLrfh4GYq7yT1ULFeyMV", "name": "get_stock_price", "input": {"ticker": "^GSPC"}}
```

**How does the tool's output get back to the model?**
It travels in a subsequent `user` message as a `tool_result` block. The `tool_use_id` must carry the `id` of the `tool_use` block being answered:

```json
{"type": "tool_result", "tool_use_id": "toolu_01D7FLrfh4GYq7yT1ULFeyMV", "content": "259.75 USD"}
```

**When is the results file available?**
The batch object's `results_url`, which points to a `.jsonl` file, is filled in only once processing ends. The `ended_at` timestamp is null until the same point, when all requests have succeeded, errored, been canceled or expired.

**How is a tool call traced to its original request?**
Use the `custom_id` given to the request, because the file may list results in a different order from the submission.